**Q: I want to shut off a Claude API key for now but might need it again next week. What are my options?**

Choose **Disable**. The API keys page in the Claude Console (`platform.claude.com/keys/api-keys`) has two ways to stop a key. **Disable** is reversible, since **Re-enable** switches the key back on. **Delete** is permanent.

One setting can block your way back: while **Allow creating new API keys** is turned off, a disabled key can't be re-enabled. That setting governs key creation for the whole organization, and an organization admin controls it on the Console's Security page, so check its state if you are counting on restoring the key.